**Project kickoff notes: reading room availability from a web-only booking site**

*Problem.* The venue's booking site shows open rooms on webpages and has no programmatic interface. We want an agent to look up availability for us.

*Approach.* Anthropic's Python and TypeScript SDKs have browser and computer toolsets for applications like this one, which let Claude work through a web browser or a desktop. Our target is a website, so we picked the browser use tool. It lets Claude navigate to the booking pages, read them and interact with them. We will run it through the browser toolset class in the Python SDK. The class is in beta.

*Driver.* We must supply a driver, the component that operates the browser. We considered three options:

1. A provider's driver. We import the class from the provider's package and set it up as the provider's docs describe, and the agent takes a few lines of code. This is the quickest option and our first choice.
2. Our own driver, written with a browser automation library such as Playwright. This is an advanced case, and we take it only if no provider's driver fits.
3. The example driver in the `browser-toolset` folder of anthropics/claude-quickstarts, available in Python and TypeScript, which controls Chromium over the Chrome DevTools Protocol (CDP). We ruled it out for deployment because it isn't production code.

*Checks.* The SDK runs the checks we configure before a tool call reaches the driver. We plan a URL policy for `navigate` and an approval callback. Calls that pass go to the driver, and the SDK turns what the driver returns into the `tool_result`.